A director of product at a travel company notices two changes since agentic coding tools arrived. Developers complain less about tedious chores, and product managers ask engineers for fewer throwaway demos. He wonders whether these observations count as evidence of value.

In Anthropic's guide "Scaling agentic coding across your organization," both appear among the ways teams measure impact. Developer satisfaction surveys capture reduced time spent on repetitive tasks and increased time spent on more thoughtful design work. Cross-team collaboration shows up as less reliance on developers to prototype and test products before deployment. The director can survey developers about how their hours split between repetitive tasks and design work, and he can record how often other teams still depend on developers for prototypes and pre-deployment testing.